**Glossary of setup terms for the Anthropic Java SDK**

**`ant auth login` profile.** One of three credential sources that `AnthropicOkHttpClient.fromEnv()` can resolve. The other two are the environment variables `ANTHROPIC_API_KEY` and `ANTHROPIC_AUTH_TOKEN`.

**`anthropic-java-aws`.** The cloud platform artifact for Claude Platform on AWS.

**`anthropic-java-core` jar.** The jar to search when a class name is unknown. List its contents and filter them without regard to case:

```
jar tf <anthropic-java-core jar> | grep -i <term>
```

**`anthropic-java-google-cloud`.** The cloud platform artifact for Claude Models on Google Cloud (Anthropic managed). It is in beta.

**`anthropic-workspace-id`.** The header that a client carries when its API key is not scoped to a single workspace. Its value is a workspace id shaped like `wrkspc_...`, and it is set on `AnthropicOkHttpClient.builder()` with `.putHeader("anthropic-workspace-id", "wrkspc_...")`.

**Cloud platform artifact.** An extra dependency that matches one cloud platform and is added beside `anthropic-java` at the same version. The set has five members: the two defined above, plus `anthropic-java-vertex`, `anthropic-java-bedrock` and `anthropic-java-foundry`.

**`GoogleCredentials`.** A class whose package is `com.google.auth.oauth2`. Code that needs it writes `import com.google.auth.oauth2.GoogleCredentials;`.

**`javap`.** The command-line tool for looking up a class or one of its builder methods once the jar is at hand, run as `javap -classpath <jar> com.anthropic.models....` with the rest of the class name filled in.